**Which value types a stored Claude Code plugin option can have**

Four kinds of value are allowed for a stored plugin option in Claude Code settings: a string, a number, a Boolean, or an array of strings. Each one is filed by option name inside an `options` field. Values that apply to a specific MCP server can go in an optional sibling field, `mcpServers`, which keeps per-server user configuration in that same shape. Both fields live in an object keyed by plugin ID, and the collection of those objects is the `pluginConfigs` setting.